A startup making a podcast-summary tool on Claude Platform wants to try encrypting stored data with its own key. One developer suggests creating a throwaway key, attaching it to see how things go, and swapping in a permanent one next month or detaching it if the trial disappoints.

Customer-managed encryption keys (CMEK) don't allow that plan. CMEK lets Anthropic encrypt certain data at rest with a key held in the customer's AWS KMS, Google Cloud KMS, or Azure Key Vault, and attachment is a lasting commitment: once a key is attached, it can't be removed or replaced. The customer can still rotate the key, but there is no detaching it or substituting a different one. Deleting the throwaway key would be worse, as Anthropic can't recover data protected by a deleted key. The team should attach the key it intends to keep.